**Q: We're writing error handling for our provisioning service. A teammate mentioned `baa_confirmation_required`. Where does that come from, and what should the handler do?**

The Admin API can return `baa_confirmation_required` on the create-workspace request when you make an Enterprise Frontier Safeguards (EFS) workspace linked to one of your customers on Claude Platform. When it does, create that workspace in the Claude Console instead of through the API, so your handler should hand the job to an Organization Admin.

That person follows **Create workspace** on the Workspaces page. They select **Use this workspace exclusively for one of your customers**, **Enterprise Frontier Safeguards**, the customer's bucket for both storage settings, and the customer's key if one was registered. The workspace's customer can't be changed afterward.